Claude Opus 5.5 gained the most from its first step up in effort on Anthropic's internal agentic-coding benchmark. Going from `low` to `medium`, its default, lifted the solve rate from 74.8% to 86.6% while the cost per attempt rose from $0.35 to $0.84 USD. Later steps added fewer points: `high` produced 88.4% for $1.38 USD, and `xhigh` produced 91.1% for $4.11 USD. The model ran alone, with five attempts per task at `medium` and `high` and one at `low` and `xhigh`.